**Compaction summaries and `max_tokens` on Claude Opus 5.6**

Compaction, a beta feature of the Claude API, produces a summary of a conversation. That summary needs room under the request's `max_tokens` limit, and the amount needed depends on the model. When Anthropic tested compaction, Claude Opus 5.6 produced longer summaries than Claude Opus 5.5. Given a `max_tokens` of 4,096 and a long conversation, Claude Opus 5.6 frequently returned no summary at all.

The recommended floor for Claude Opus 5.6 is 16,000. Effort, the main control over how much the model thinks, changes that figure: at `xhigh` or `max` effort the floor rises to 64,000, and the response should be streamed. The parameter is spelled `maxTokens` in the Java and PHP SDKs and `MaxTokens` in the C# and Go SDKs.

Which request carries the limit follows from the way compaction is triggered. An application can compact on demand, by sending a request that asks for the summary. In that case the larger limit belongs on that request, and the application must also handle the case in which the summary is missing.

Alternatively, compaction can happen at a token threshold. Here the larger limit belongs on every request that turns compaction on. This mode can fail quietly: a limit that is too low can yield a truncated summary or none, and the API reports no error.